To get an Unreal app into a Zoom meeting through the Meeting SDK, a developer gathers several things: the `meetingNumber` and password that identify the meeting, a signature/JWT for the Meeting SDK that the backend produces, and the app's Client ID and Secret. Host start flows add one more credential when needed, a ZAK. This list appears under "Confirm Required Credentials" in the Meeting SDK Unreal 5-Minute Preflight Runbook, a file of the partner-built Zoom plugin in Anthropic's knowledge-work-plugins repository.